**Three causes behind `linked_organization_spend_limit_reached`**

`linked_organization_spend_limit_reached` is returned by the Claude API when a request billed to a Linked billing (beta) customer is refused over spending. It has three possible causes: the customer's spend cap for the app, the organization's **Monthly spend limit**, or a lack of credit that can pay. The error doesn't identify which one applies. An app also can't read the customer's cap or how much of it has been used, so it should ask the customer to review all three.